Swapping the model ID from `claude-sonnet-5` to `claude-sonnet-5-5` while leaving every other field alone will not preserve how much the model thinks. The calibration of the levels changed between Claude Sonnet 5 and Claude Sonnet 5.5, so the value tuned for the old model should not simply be reused. Measure the levels again on your own evals and pick from the new results. The field to re-tune is the effort parameter, `output_config.effort` in the Messages API, which controls token spending.